**How much changes when I move from the compaction loop to background compaction?**

*I assumed async compaction on the Claude API was a separate request type with its own error handling. Do I need to rewrite everything?*

No, it isn't a different request. Background compaction (beta, header `compact-2026-09-04`) differs from the ordinary compaction loop, which waits for its summary, in two ways only. First, the compaction request runs while the conversation keeps going on its full history. Second, the swap of the summary into your history waits until the compaction block arrives. The request you send and the block you get back are identical to those in the loop. How you continue from the summary is also unchanged, and so is how you deal with a missing summary or an error.